The versions of one Managed Agents agent are available from /v1/agents/{agent_id}/versions with a GET request. Each item in the listing uses the ordinary agent type, `BetaManagedAgentsAgent`, so the full result is `SyncPageCursor[BetaManagedAgentsAgent]`. In the Anthropic Python SDK, this call sits in the beta namespace under the `versions` resource of agents, and its full name is `client.beta.agents.versions.list`.

```python
client.beta.agents.versions.list(agent_id, **params) -> SyncPageCursor[BetaManagedAgentsAgent]
```